**How to Catch Retired Claude Model IDs at Startup (Python)**

A service that reads its model ID from configuration can check it before sending traffic. This plain Python helper stops on retired models, which are no longer available, and warns on deprecated ones, which retire soon.

```python
RETIRED = {
    "claude-sonnet-4-5-20250929": "Nov 30, 2026",
    "claude-opus-4-1-20250805": "Aug 5, 2026",
    "claude-sonnet-4-20250514": "Jun 15, 2026",
    "claude-opus-4-20250514": "Jun 15, 2026",
    "claude-3-haiku-20240307": "Apr 20, 2026",
    "claude-3-7-sonnet-20250219": "Feb 19, 2026",
    "claude-3-5-haiku-20241022": "Feb 19, 2026",
    "claude-3-opus-20240229": "Jan 5, 2026",
    "claude-3-5-sonnet-20241022": "Oct 28, 2025",
    "claude-3-5-sonnet-20240620": "Oct 28, 2025",
    "claude-3-sonnet-20240229": "Jul 21, 2025",
    "claude-2.1": "Jul 21, 2025",
    "claude-2.0": "Jul 21, 2025",
}

DEPRECATED = {
    "claude-opus-4-5": "Jan 22, 2027",
    "claude-opus-4-5-20251101": "Jan 22, 2027",
    "claude-mythos-preview": "TBA",
}

def check_model(model_id):
    if model_id in RETIRED:
        raise SystemExit(f"{model_id} retired on {RETIRED[model_id]}")
    if model_id in DEPRECATED:
        print(f"{model_id} is deprecated; retires {DEPRECATED[model_id]}")
```

The retired entries cover three Opus models (Claude Opus 4.1, 4 and 3), the Sonnet line from Claude Sonnet 3 to Claude Sonnet 4.5, Claude Haiku 3 and Claude Haiku 3.5, and Claude 2.0 and 2.1. Claude Sonnet 3.5 needs two rows because it had two dated IDs.

`DEPRECATED` holds three keys for two models. Claude Opus 4.5 can be written as its alias, the short name `claude-opus-4-5` that is preferred, or as its full dated ID. Claude Mythos Preview has no alias and no announced date.

Run the check for the Claude API, Claude Platform on AWS, Microsoft Foundry and Claude Models on Google Cloud (Anthropic managed). Skip it for Amazon Bedrock and Claude Models on Google Cloud (Google managed), whose schedules are separate. It would wrongly block Claude Sonnet 4.5 on Bedrock's `bedrock-runtime`, where that model is still served.